**Output caps tuned for an older model**

Product manuals translated by a documentation vendor started ending mid-paragraph after a switch from Claude Haiku 4.5 to Claude Sonnet 5.6. The manuals hadn't grown, and the cap on response length had been fitted closely to their usual size.

The tokenizer, which divides text into the tokens that the API counts, explains it. For identical text, Claude Sonnet 5.6 produces about 30 percent more tokens than Claude Sonnet 4.6, Claude Sonnet 4.5, Claude Sonnet 4 and Claude Haiku 4.5. The exact increase depends on the content. A translation that took 3,000 tokens may now take roughly 3,900.

The vendor should revisit `max_tokens` in its Messages API requests (`maxTokens` in the Java and PHP SDKs, `MaxTokens` in C# and Go). Its cost estimates need redoing too, using counts from its own manuals.